An intern at a private equity firm finds an earnings press release that looks complete and official, but it is dated five months ago. He asks whether it is close enough to use for an update on the company.

Under the workflow of the earnings-analysis skill, in the earnings-reviewer plugin of Anthropic's anthropics/financial-services repository, it is not. The workflow applies a three-month rule. Claude is told to look at the date of the release it found and calculate whether that date is within the last 3 months of today's date.

If it is, Claude proceeds to the next step. If the release is older than 3 months, the workflow treats it as the wrong quarter and tells Claude to search again for something more recent instead of continuing. The calculation depends on having written down today's date first. A five-month-old release fails the test.